`org_model_low_agentic_mode_updated` is an activity type returned by `GET /v1/compliance/activities` in the Claude Compliance API. It records that an administrator turned efficient mode for unified Chat and Cowork on or off for an organization or a role. The boolean `enabled` field says whether efficient mode is now turned on for that organization or role, which the fields `principal_type` and `principal_id` identify.